Scan Codebase is the option of the Claude Security plugin for Claude Code (in beta) that covers a whole repository, including code that the user didn't write. It maps the repository's architecture, builds a threat model for every component, fans research agents out across the code to look for vulnerabilities, and verifies what those agents find.